**Managing campaign contact lists in Zoom Contact Center**

Updating campaign contact lists in a batch is done in the Zoom Contact Center API with PATCH on the collection path `/contact_center/outbound_campaign/contact_lists`, operation ID `Batchupdatecampaigncontactlists`. The same path creates a list with POST (`createCampaignContactList`) and returns the existing lists with GET (`listCampaignContactLists`). When only one list is involved, its ID goes in the path, `/contact_center/outbound_campaign/contact_lists/{contactListId}`, where GET gets it, PATCH updates it and DELETE removes it. The Zoom plugin's rest-api skill in anthropics/knowledge-work-plugins records these under Campaigns.